**Under MCP sessions, could my server count on clients reconnecting to the old session? And did subagents inherit their parent's?**

No on both counts, according to SEP-2567, the Model Context Protocol proposal created on 2026-03-11. It reported that almost no clients resumed a previous session after a disconnect or a restart, so a server could not plan on seeing the same session again. For subagents, meaning the helper agents an orchestrator spawns, no convention existed at all: a subagent might share its parent's session or might be given a separate one. A server author had no dependable way to predict either behavior for an arbitrary client. SEP-2567 used these gaps to argue for removing sessions and carrying state in explicit identifiers instead.